Getting `404` from the beta Claude Tag API for a Slack workspace doesn't always mean that your Claude Enterprise organization lacks ownership. Three requests fail this way for a workspace owned solely through an Enterprise Grid until it's set up: listing its channels, looking up one of its channels that isn't set up, and filtering List Slack Workspaces by Slack's ID for it. One way forward is Set Up Slack Channel, which works for a channel in that workspace and sets up the workspace too, without any settings.